**Q: Making a compatibility table for our Amazon Bedrock deployments. Which newer Claude models there still take `computer_20251124`?**

Four of them do. On Amazon Bedrock, the earlier computer use tool `computer_20251124` is still accepted for Claude Opus 5.5, Claude Sonnet 5.5, Claude Fable 5.2 and Claude Mythos 5.2. Mark Claude Opus 5.6 and Claude Sonnet 5.6 as unsupported: with those two models the earlier computer use tools return a 400, and Bedrock is no exception. They need the computer toolset, the current form of computer use:

```json
{"type": "computer_toolset_20260801"}
```

Keep the oldest version in a separate column of your table. The Bedrock allowance covers `computer_20251124`, while `computer_20250124` is accepted on no platform for Claude Sonnet 5.5, Claude Fable 5.2 or Claude Mythos 5.2.